Priya builds a literature-review agent for a biotech startup. After each run she copies the agent's conclusions into a text file and pastes them into the next day's first prompt, so she decides by hand what gets kept.

The Claude API's memory tool, `memory_20250818`, moves that decision to the model. Claude issues file operations as tool calls, and her application executes them against storage she implements. The Claude Cookbook context engineering notebook, published March 20, 2026, wires this up in Python:

```python
memory = MemoryToolHandler()
memory_s1 = run_research_session(
    S1_TASK,
    memory_handler=memory,
    max_turns=15,
    label="memory/s1",
)
```

`S1_TASK` is the task prompt string. `MemoryToolHandler` and `run_research_session` are defined by the notebook and are not SDK functions. The handler is file-backed, implements view, create, str_replace, insert, delete and rename, and guards against path traversal. In production, Priya should also cap file sizes and total directory size.